**Deferred tools and the rule they escape**

Deferred tools are the one kind of tool that the fixed-`tools` rule exempts. On Claude models with preserved thinking (Claude Fable 5.2 and Claude Opus 5.5 among them), earlier thinking stays valid only while the content ahead of it is unchanged, and the `tools` array of a Claude API request comes before all of that thinking. For any tool that isn't deferred, an addition, change, or removal in the array invalidates the thinking, even when the change is a single reworded sentence in a description.